Five frames per second is the dividing line for video and screen share codecs in Zoom RTMS. When fps is greater than 5, the codec is `H264`, value 7. At exactly 5 fps or below, the options are two image formats, `JPG` (value 5) and `PNG` (value 6). The Zoom plugin's `rtms` skill in anthropics/knowledge-work-plugins records these conditions for the `MEDIA_PAYLOAD_TYPE` enum.